**A `/ship` or `/steward` watch: pull request events and failures that end it**

A watch is the ongoing work that Claude does on a pull request from your Claude Code session. These events on the pull request end it:

- It is merged or closed.
- PR Steward, the agent that an organization sets up, labels it.
- Seven days pass.

Closing has an exception: a watch that can't see checks or comments can continue after you close the pull request. A watch can also end early because of an error, a declined prompt or a usage limit.